**Review comments on an evaluation plan for a Claude sentiment feature**

A developer proposed a feature in which Claude labels the sentiment of product reviews and writes a short justification. The reviewer's comments apply guidance from the Claude documentation used in the Claude Cookbook guide "Retrieval augmented generation" (July 2, 2024), which was written for the models of that period.

**Plan: "Success means the labels look right."**
Replace this with a quantitative metric. F1 score was the example given for sentiment analysis models. Choose a specific target for it, and derive that target from industry benchmarks and from earlier experiments.

**Plan: "Ask Claude whether each justification is good."**
The grader has no standard to apply here. Grading LLM (large language model) output with Claude called for two inputs, namely the output itself and a detailed rubric, along with an instruction to evaluate one against the other and determine correctness. Write the rubric before running the grader.

**Plan: "One plain paragraph as the classification prompt."**
Consider adding XML tags together with other prompt engineering techniques. Labeled sample reviews can sit in `<examples>` tags for multishot prompting, and chain of thought can separate reasoning in `<thinking>` tags from the result in `<answer>` tags. The documentation described prompts built this way as "super-structured, high-performance prompts". A skeleton might look like this:

```
<examples>
...labeled reviews...
</examples>
Explain your reasoning step-by-step in <thinking> tags,
then give the label in <answer> tags.
```